While wiring up a fleet-maintenance assistant, Tomás asks his administrator for an Admin API key. He assumes that registering each trucking company with Anthropic needs one.

It doesn't. Registering an end customer on Claude Platform means creating a user profile, and he does that in the organization that serves his end customers. Creating and managing user profiles takes an access token for that organization with the `workspace:developer` scope, obtained for example through Workload Identity Federation. The credential must also have the developer role or higher.

The services that answer mechanics' questions have a lighter requirement. They only attach a user profile ID to their requests, and any credential from the same organization that can call the Messages API works for that. Tomás can give the scoped token to the registration job and leave the other services' credentials alone.